# Design note: controlling Claude Tag's access to Datadog

The Datadog connector lets Claude query metrics, logs, and monitors while debugging in channels where it is on. Several separate controls determine how much access that amounts to.

**Identity.** Claude Tag connects with a credential of Claude's own and not a person's. In Datadog, that means a service account holding both an API key and an Application key.

**Scope in Datadog.** Of the two keys, the Application key is the one that carries the read scopes. It should be restricted to read-only roles.

**Where the credential is applied.** Injection happens outside the sandbox: the Agent Proxy adds the Datadog credential at the network boundary.

**Routes.** The connector starts with path prefixes, which set the API routes that Claude may call. Included are metric, log, trace, and RUM queries, along with monitors, downtimes, dashboards, SLOs, notebooks, events, hosts, service definitions, and incident search. Datadog's management routes for keys, users, integrations, and log configuration are left out, so Claude can't reach them through the connector. An admin can tighten this, for example to `GET` only, or allow one more route. The path is **Organization settings > Claude Tag > Claude's connectors**, then the Datadog connector, then the menu on the credential's row in the **Access from** table, then **Edit**.

**Reach across the organization.** This control has a timing constraint. When a credential is the first one added for a service from the **Claude's connectors** tab, saving it turns it on in every workspace and channel at once. An admin who wants Datadog in only some of them should work out where the new connector applies before clicking **Connect**.